**Q: I'd like my own copy of my old Claude chats, especially the Sonnet 4.6 ones. Did I miss my chance when that model was removed?**

You haven't missed anything. You can export your Claude data at any time, and an export is the way to keep a copy of your chats, including the ones made with Claude Sonnet 4.6. Anthropic removed Sonnet 4.6 from the model selector in Claude on the Free, Pro, Max, and Ultra plans as of December 8, 2026, but it deleted nothing in doing so. Your Sonnet 4.6 chats are still in your account.